**Once I add an SSO issuer to self-hosted Claude Managed Agents, the server API key is switched off automatically, right?**

No, the two are separate settings. `auth.issuers` lists the OpenID Connect issuers whose tokens the server accepts, and it has no default. `auth.refuse_server_api_key` decides whether the server refuses its API key on every route, and it stays `false` until you change it.

Setting it to `true` needs at least one issuer. It also makes every admin CLI command that takes the key fail, so check which of those you depend on first.

Both settings are file-only, with no environment variable. Edit `compose.config.yaml` on Docker Compose or the Helm chart's `server.config` value on Kubernetes, then restart the servers and check that they started.